The PIN-based form assistance flow in the co-browsing guide of the partner-built Zoom plugin (anthropics/knowledge-work-plugins) connects a customer and an agent through Zoom Cobrowse. The customer clicks "Get Help" on the form page, and a PIN is generated and displayed. After calling support, the customer shares that PIN. The agent enters it, sees the customer's form, and uses annotations to highlight the next field while the customer fills it in. Sensitive fields such as SSN and medical info remain masked from the agent.